To add a new environment on the Claude platform, a developer sends the desired configuration in a POST request. To see which environments exist, the developer sends a GET request to the same path and can page through the results, since the listing supports pagination. These two calls are Create Environment and List Environments in the beta Environments API, both at `/v1/environments`.

```
POST /v1/environments   (Create Environment)
GET  /v1/environments   (List Environments)
```